# Troubleshooting: A Local Tool Is Missing from Some Claude Surfaces

**Symptom:** A tool works in Claude Desktop but does not show up in Claude on the web or on mobile.

**Likely cause:** The tool is connected as a desktop extension, the kind of connection that goes through the Claude Desktop app and runs locally. Desktop extensions are available in Claude Desktop and Claude Code only, so their absence from web and mobile is expected. If the tool lives on your computer, such as a local folder, a database on localhost or a desktop application, the extension is the correct connection type. Use the tool from Claude Desktop or Claude Code.

---

**Symptom:** A plugin works in Cowork and Claude Code, but not in chat.

**Likely cause:** The plugin references a local MCP server (MCP is an open standard, and plugins bundle MCP servers). A plugin of that kind works in Cowork and Claude Code and does not work in chat. A plugin that references a remote MCP server behaves differently: adding it makes it available everywhere.

---

**Symptom:** You want to install a desktop extension and cannot find the place to do it.

**Fix:** In Claude Desktop, open Settings, go to Desktop app, and select "Manage" next to Extensions. The older Settings layout lists it differently, under Settings → Extensions, so check there if the first path does not match your screen.